Understanding both sides of the legal dispute over Lake Tahoe's lead cables meant reading convoluted filings in which partisan writing could sway a reader. One community team wanted to grasp the arguments and where opinions differed, without needing to reach conclusions of its own. Anthropic reports that Claude helped review the filings from each side for that team, the Tahoe Lead Removal Project.